# How to Fall Back from a Fast Mode Request with the Anthropic Python SDK

Client-side fallback uses SDK middleware to resend a refused Claude API request to another model. These steps make the retry of a fast mode request (`speed="fast"`) run at standard speed.

**1. Register the middleware with a `None` speed.**

```python
from anthropic import Anthropic, BetaRefusalFallbackMiddleware

client = Anthropic(
    middleware=[
        # None removes speed from the retry
        BetaRefusalFallbackMiddleware([{"model": "claude-opus-4-8", "speed": None}]),
    ],
)

response = client.beta.messages.create(
    model="claude-opus-5-5",
    max_tokens=1024,
    speed="fast",
    messages=[{"role": "user", "content": "How do I prevent buffer overflows in C?"}],
)
print("Served by", response.model)
```

If Claude Opus 5.5 refuses, this client sends the request to Claude Opus 4.8 at standard speed.

**2. Use `None` on every entry.** For client-side fallback the correct value is null (`None` in Python), not `"standard"`. Null takes the field out of the retry.

**3. Don't simply leave the key off.** An entry without `speed` retries at `"fast"`. On a model that has no fast mode, the result is a 400 error. When that retry meets a 429 or 529 error instead, the middleware tries one more time with `speed` removed. An entry that explicitly says `"fast"` remains fast only.

**4. Check what happened.** `response.model` names the model that answered, and `usage.speed` gives the speed. Streaming limits the second check: `usage.speed` holds on to the value from the first event, and no field reports the speed of a fallback model that takes over later in the stream.